The schedule trigger on a Claude Code cloud scheduled task (research preview) fits recurring upkeep. For backlog maintenance, it runs every weeknight with an issue tracker added as a connector; the task reads issues opened since the last run, applies labels, assigns owners based on the area of code referenced, and posts a summary to Slack. For docs drift, it runs weekly; the task scans PRs merged since the last run, flags documentation that references changed APIs, and opens update PRs against the docs repository for an editor to review.